**Question:** What timestamp format is safe for date filters in the Claude Compliance API?

**Answer:** Use RFC 3339 with an explicit UTC offset for every `created_at.*` and `updated_at.*` filter. Both `2024-03-01T00:00:00Z` and `2024-03-01T00:00:00+00:00` are good examples. Two failures are possible, each a 400 `invalid_request_error`. A value that can't be parsed as a date or timestamp produces a message such as `created_at.gte: Input should be a valid datetime or date, invalid character in year`. The list of local sessions (sessions that run on users' machines) also rejects a timestamp that has no offset, with `created_at.gte: Input should have timezone info`. This request carries the offset:

```text
GET /v1/compliance/apps/sessions/local?created_at.gte=2024-03-01T00:00:00Z
```